**Q: I log in to the Claude Console and Anthropic sends our invoices. Does using that console mean we're on Claude Platform on AWS?**

The billing tells you more than the console does. Being billed by Anthropic describes a direct Anthropic account, which is a distinct product from Claude Platform on AWS. Direct accounts cover the first-party Claude API and claude.ai plans, and they are managed in the Claude Console and at claude.ai.

Claude Platform on AWS also uses the Claude Console, which explains the overlap. It is billed through AWS Marketplace, though, and managed in the Claude Console together with the AWS Console, with Claude Console access going through the AWS Console.